**Exact commands the cookbooks review-issue command runs once I approve?**

After approval, `.claude/commands/review-issue.md` in anthropics/claude-cookbooks has Claude act through the GitHub CLI. `$ARGUMENTS` is the issue number, and every call includes `--repo anthropics/claude-cookbooks`.

This call posts a comment:

```bash
gh issue comment $ARGUMENTS --repo anthropics/claude-cookbooks --body "YOUR_RESPONSE"
```

This one adds labels:

```bash
gh issue edit $ARGUMENTS --repo anthropics/claude-cookbooks --add-label "label1,label2"
```

Closing has two forms, one with a reason and one with a comment:

```bash
gh issue close $ARGUMENTS --repo anthropics/claude-cookbooks --reason "not planned"
```

```bash
gh issue close $ARGUMENTS --repo anthropics/claude-cookbooks --comment "Closing because..."
```

Which of these run depends on what the user approved: posting the response, adding the labels or closing the issue.